Some prompts are trivial and others need long reasoning, and an application rarely knows in advance which kind it is sending. Claude 4.6+ models can settle this dynamically, deciding when to think and how far to go. The mode is named adaptive thinking, and it is the one to choose in Java SDK code that calls the Claude API with Sonnet 4.6+, Opus 4.6+, or Fable / Mythos 5/5.1/5.2. The class that represents it is `ThinkingConfigAdaptive`.